Ten ecosystems open with a single setting in a Claude Managed Agents (beta) cloud environment on `limited` networking. Seven are languages (PHP, Ruby, Java, Go, Rust, Python and Node.js), and the other three are Ubuntu's apt, containers and code hosting. Their public hosts join whatever `allowed_hosts` already names. The exact hosts are chosen by Anthropic and are subject to change. There is a cost: for an agent that reads untrusted input, a prompt injection that succeeds could use these hosts to move files out. The setting is `allow_package_managers`, given the value `true`.